# Worked example: fixing a slide heading in Claude Slides with a screen reader

Amara uses a screen reader on Windows and wants to correct a typo in a deck in her Claude conversation. On her keyboard, the key called Return is labeled Enter.

She presses Tab until she reaches the deck in the conversation, then Enter. The deck opens in a panel beside the chat, and focus, the place her next key press goes, moves to that panel. More presses of Tab carry her through the header's buttons and into the deck. Shift+Tab would take her back to the header.

In Claude Slides, Tab reaches the slide as one stop. Enter is still the key for going in while a screen reader is running, so she presses it. Tab and Shift+Tab now move among the objects on the slide, and she can't overshoot, because Tab doesn't leave a slide. The heading belongs to a group, so she presses Enter on the group, tabs to the text box, and presses Enter again to edit it. For any button along the way, either Enter or Space would press it.

With the typo fixed, she presses Escape to finish editing. She has two ways up from here. Shift+Enter climbs a single level at a time, while Escape takes her back out to the slide. She is done, so she uses Escape.

She keeps pressing Escape, moving outward step by step; had a menu, pop-up, or dialog been open, it would have closed first. When she hears "Artifact panel" and the deck's title, focus has reached the panel, and the panel is still open.